For running a trial, the Case Report Form is shortened to CRF, Electronic Case Report Forms to eCRF, the Clinical Monitoring Plan to CMP, the Data Coordinating Center to DCC, the Manual of Procedures to MOP and the Schedule of Activities to SOA. For analysis and coding, the Statistical Analysis Plan is SAP, Intention-To-Treat is ITT, Analysis of Covariance is ANCOVA, Least-squares Means is LSMEANS, System Organ Class is SOC and the Medical Dictionary for Regulatory Activities is MedDRA. These definitions come from the abbreviation list in FDA-Clinical-Protocol-Template.md, an asset in Anthropic's anthropics/healthcare repository.